A team that already has a key in AWS KMS doesn't need a new one for Claude: swapping in a replacement key policy lets the existing key serve. Extra care applies if Claude data is already protected by that key, since the replacement then needs one additional statement. A team that wants only certain workspaces to use the key can list their compartment IDs. These options belong to the setup of customer-managed encryption keys (CMEK) with AWS KMS.